Writing a cache marker directly into an original tool definition modifies that definition, and this could cause issues if the tools are reordered later. Python code that calls Claude on Google Cloud's Vertex AI avoids the problem with two `.copy()` calls, one for the list and one for its final schema, and sends only the clone:

```python
tools_clone = tools.copy()
last_tool = tools_clone[-1].copy()
last_tool["cache_control"] = {"type": "ephemeral"}
tools_clone[-1] = last_tool
params["tools"] = tools_clone
```

The `params` dictionary carries the request's parameters. This is the recommended way to apply prompt caching to tool schemas.